**Q: What did Bain & Company and Anthropic announce in August 2026?**

On August 25, 2026, Bain & Company and Anthropic announced a global partnership. Its stated purpose was to help enterprises move from AI experiments to deployments that produce measurable business results. As part of the announcement, Bain joined Anthropic's Claude Partner Network as a Global Premier partner, and the two firms said they would work together on client engagements spanning AI strategy, technology modernization, and AI-enabled operations. The partnership built on Bain's own rollout of Claude, Anthropic's AI model, to its 19,000 employees.